With little time to validate designed protein binders, the first job is the controls, meaning positives and negatives passed through the same protocol as the designs. The job does not end after one pass, because every protocol introduced later gets the controls run through it as it arrives. This priority opens the "Order of work when time is short" in the binder-gauntlet skill of the anthropics/life-sciences repository, where the controls check is labelled A3.